**Logging or blocking shell commands that run as a Claude Code skill loads**

A `PreToolUse` hook in Claude Code won't see the shell commands that a skill executes at load time through the `` !`<command>` `` syntax, since that hook type isn't triggered for them. Those commands are checked against the permission rules first. To record or stop the ones that get through that check, set up a `PreSkillShellCommand` hook.